Access to an AI tool does little for productivity until the person using it has enough experience to see what it makes possible. That finding is one company's own, reported by its CEO, Wain Kellum, in an Anthropic customer story. It came from giving Claude to the entire company, in a rollout that was deliberately not slow-rolled so that staff would move down the learning curve as quickly as possible. The company is Canto, which sells digital asset management software.